Possible loss of files and the lack of any undo are the two risks to weigh when cleaning up the sessions of a Claude Managed Agents agent that risk detection flagged. An administrator handles each existing session by updating its tools or by archiving it. Both of those risks belong to the second choice, archiving the session.